The Claude Security plugin's attack-surface-analysis skill, in Stage 1 (Default Attack Surface Reduction), has Claude keep a record for each candidate, meaning code that is reachable in the default configuration but unused by default functionality. A record holds five things: the entry point, the authentication required, the interaction required, the code path, and the lines of code (LoC) that become reachable. Records are kept under `findings/`, and each one is named for the candidate's id so that every claim can be checked against a trace.